A wholesale florist's developer drafted an update script that launches all the replacement containers at once and moves on without reading any logs.

The no-gap Docker Compose change for a Claude Enterprise MCP tunnel, available when its four conditions hold, brings up the second project in two checked stages. The proxy starts alone:

```bash
OLD=$(docker compose config | sed -n 's/^name: //p'); NEW=mcp-tunnel-$(date +%s)
docker compose -p "$NEW" up -d mcp-proxy && sleep 5 && docker compose -p "$NEW" logs mcp-proxy
```

She goes on only if that log contains `mcp-proxy listening`. The tunnel client follows, in the same shell:

```bash
docker compose -p "${NEW:?}" up -d && sleep 5 && docker compose -p "$NEW" logs tunnel-client
```

This log must show `relay authenticated` and no `at capacity` line. Once the new client connects, either project can take a member's call. When a stage fails, she runs `docker compose -p "${NEW:?}" down` and undoes or corrects the edit immediately.